**Is there a separate "timeout" or "pending" status when I validate an external key, or just pass/fail?**

Just two values exist. In the response from the Claude API's Validate External Key endpoint (beta organization API), `status` is either `"success"` or `"failure"`. Anthropic tests your key by running an encrypt/decrypt roundtrip against the configured KMS (key management service) key. The status is `"success"` when that roundtrip succeeded. It is `"failure"` when the roundtrip failed and also when it timed out, since Anthropic waits up to 30 seconds for the result. A timeout therefore shows up as `"failure"`, and the `error` field of the same response carries the message.